A junior analyst at a boutique advisory firm is asked to write up an entire industry for a partner by next week, covering how big it is, who leads it and where it is heading. She wants a ready-made method for that kind of report. Anthropic's anthropics/financial-services repository on GitHub contains one: the `sector-overview` skill, part of the market-researcher agent plugin, stored at `plugins/agent-plugins/market-researcher/skills/sector-overview/SKILL.md`. The skill creates comprehensive industry and sector landscape reports covering market dynamics, competitive positioning, key players and thematic trends. It is meant for four kinds of work: client requests, sector initiations, thematic research pieces and internal knowledge building. Her partner's request falls under the last of these. The repository states that its agents draft analyst work product for review by a qualified professional, so the report still needs the partner's sign-off.